**Q: I work in Claude Code. Do I have to download a ZIP and upload it to get the clinical trial protocol skill?**

No, the ZIP upload is the route for Claude.ai. In Claude Code, you install the Clinical Trial Protocol Draft Generation skill with two commands, run in this order:

```
/plugin marketplace add anthropics/life-sciences
/plugin install clinical-trial-protocol@life-sciences
```

The first command adds the `anthropics/life-sciences` marketplace, and the second installs `clinical-trial-protocol` from it. Note that the name in the install command is `clinical-trial-protocol`, without the `-skill` suffix that the ZIP file's name carries. This is a sample skill meant as a starting point for customization, so review its README.md file before using it.